**Q: New to this. I'm writing a script to set the default install behavior for our company's plugin marketplace in Claude. What kind of key does it need?**

Use an Admin API key that carries the `write:plugins` scope. That is the credential accepted by the Update Plugin Marketplace endpoint, `POST /v1/organizations/plugin_marketplaces/{marketplace_id}`, which sets the default installation setting of one of your organization's own plugin marketplaces. Send the key as a bearer token:

```bash
-H "Authorization: Bearer $ANTHROPIC_API_KEY"
```

Here `ANTHROPIC_API_KEY` must hold the Admin API key with `write:plugins`. Check your organization type too: the Plugins API serves Claude Enterprise organizations only, not Claude Platform (Claude Console) organizations or organizations with HIPAA readiness enabled.